**Q: Total beginner here. Where do I click to make my own plugin in Claude?**

On a paid plan (Pro, Max, Ultra, Team or Enterprise), follow these steps:

1. Select Customize > Plugins > Add > Create with Claude. A conversation opens with a request already filled in.
2. Describe the plugin you want to build.
3. When Claude is done, it presents the plugin as a file card.
4. Select Save plugin to add it to your account.

A plugin is a group of files that can teach Claude a specific job, and Claude builds those files from your description. Remember the last step, since Save plugin is what puts the result in your account.